Two teams at a solar panel installer are each shutting down a copy of their Claude connection. One deploys through Argo CD, the other applies Kustomize output, and neither sees removal steps written for its tool.

Claude Enterprise MCP tunnel installs managed by Argo CD or `kubectl apply` (including Kustomize) follow the Helm instructions wherever the tool has none of its own. To stop the install, they leave out `helm uninstall` and the `&&` before it:

```bash
kubectl -n mcp-tunnel scale deployment/mcp-tunnel --replicas=0
kubectl -n mcp-tunnel wait --for=delete pod --timeout=330s \
  -l app.kubernetes.io/instance=mcp-tunnel,app.kubernetes.io/component=gateway
```

The Argo CD team turns off automated sync before running these, then deletes the install's Application when the pods are gone. The Kustomize team waits for the pods to go and then deletes the resources in the install's manifests from the cluster.